Getting Claude Code access as a Custom-role member of a Claude Enterprise organization takes two steps. First, ask an Owner for one of two changes: a switch from Custom to a standard role (User is one example), or a custom role that grants Claude Code, assigned to a group you belong to. Owners do this at claude.ai/admin-settings/roles. Second, after the change, start `claude` and sign in once more. This sequence resolves `Claude Code access has not been granted for this account`.